The work-along companion is the record a learner fills in during the Claude Academy course "Deploying Claude Enterprise with Confidence." It is introduced in Lesson 1 and completed lesson by lesson, capturing what was decided and who owns each decision. Once filled in, it becomes the rollout plan for Claude Enterprise, which the learner keeps and walks stakeholders through at kickoff.